**When did `ant` pick up compaction and MCP tool-list pinning?**

*I'm reviewing which newer API features our CLI version supports. Where do compaction, inline tool definitions and pinned MCP tool lists fall, and are they stable?*

They arrived in two releases of the Anthropic CLI (`ant`), one week apart, and both release entries carried a beta label.

Version 1.33.0 (2026-09-15) added the `compaction` parameter and signed compaction blocks as a beta. Version 1.35.0 (2026-09-22) added support for inline tool definitions and for MCP (Model Context Protocol) tool-list pinning, in an entry marked beta.

For compaction alone, 1.33.0 is enough. To have all three features, use 1.35.0 or later, and account for the beta label that they shipped with.